**`tasks/delete` in MCP SEP-1686**

`tasks/delete` asks a receiver, the party running a task, to remove that task and its results. In SEP-1686 (Tasks), the Model Context Protocol proposal created 2025-10-20, honoring the request is discretionary. A receiver MAY accept or reject deletion of any task, MAY decline to support deletion at all, or MAY allow it only for certain statuses, such as terminal ones. Once it accepts, it SHOULD delete the task along with all associated results and metadata. These rules belong to the experimental tasks feature of the `2025-11-25` specification, which the SEP preserves as a historical record.